**I want short-lived Claude workspaces that I spin up and tear down from Python. What are the calls, and is teardown safe to undo?**

With Admin API credentials, the Anthropic Python SDK handles both:

```python
import anthropic

client = anthropic.Anthropic()

workspace = client.organization.workspaces.create(name="Production")
print(workspace.id, workspace.name)

archived = client.organization.workspaces.archive("wrkspc_01JwQvzr7rXLA5AGx3HKfFUJ")
print(archived.id, archived.archived_at)
```

`create` returns an object with `id` and `name`; `archive` returns one with `id` and `archived_at`. Teardown is permanent, since an archived workspace can't be restored. Within seconds, every Developer API key created for that workspace is archived too, and keys scoped to the organization lose the ability to act in it. Confirm the workspace ID before calling `archive`.